A support assistant built on the Claude API might need to read any page a user links except pages on one internal host. That calls for a deny list, which the web fetch tool provides as `blocked_domains`. The opposite need, reading from a fixed set of sites and nowhere else, is met by `allowed_domains`. Setting both together is not permitted. An agent running on Claude Managed Agents takes the same fields on the `web_fetch` entry in its agent toolset.

```json
{
  "type": "web_fetch_20250910",
  "name": "web_fetch",
  "blocked_domains": ["private.example.com"]
}
```